Lucia coordinates a food bank where volunteers swap duties often. Describing the donation intake routine, she wonders whether to leave names out, since the assignments may be different in six months. The `/process-doc` skill in Anthropic's Operations plugin, which turns a description into a standard operating procedure (SOP), advises her to put them in. Its tip "Name the people" says: "Even if roles change, knowing who does what today helps get the process right." Lucia would tell Claude that Ben weighs the donations, that Carmen owns the intake log, and that the drivers get told when a pickup is ready. The SOP template asks for this kind of detail in its RACI matrix, which lists who is Responsible, Accountable, Consulted and Informed for each step.